**Q: For the state policy crawl in Anthropic's fraud-detection skill, I assume a CMS.gov or KFF summary page is a fine starting point for a state's Medicaid rules?**

No, those pages are ruled out. `state-policy/CRAWL.md`, in the fraud-detection skill of the healthcare plugin (anthropics/healthcare), says the target is the state Medicaid agency's own provider-manual or policy-guidelines index, meaning the page from which its policy documents are linked, and "NOT a CMS.gov or KFF summary page". To discover that index URL, the file tells Claude to run this web search, with the state's name filled in:

```
<state name> Medicaid provider manual policy guidelines billing site:.gov
```

The URL found this way is then opened in Chrome so that its policy-PDF links can be captured.